A key ID alone cannot separate builds uploaded by different runs under one key, and it is no help when you do not know your `api_key_id`. For those cases, Claude Platform's Plugins API check for a stored upload adds a comparison of text that you supplied with the upload, which only works if each build carries its own value. When the item in question is a plugin, the text is on the version named by `latest_version_id`. The field to fill and compare is `release_notes`.